**I run one container per session for Claude Managed Agents on my own infrastructure. What should the Python entrypoint look like, and which API key goes in the client?**

None goes in the client. In a self-hosted sandbox-per-session image, the worker authenticates with the per-session work secret, which your spawn script forwards as `ANTHROPIC_WORK_SECRET`. `EnvironmentWorker`, the SDK class that executes a session's tools, services one already-claimed work item through `handle_item()`. Run that call as a task and cancel it on SIGINT or SIGTERM:

```python
import asyncio, contextlib, signal
from anthropic import AsyncAnthropic
from anthropic.lib.environments import EnvironmentWorker


async def main() -> None:
    async with AsyncAnthropic() as client:
        task = asyncio.create_task(EnvironmentWorker(client, workdir="/workspace").handle_item())
        loop = asyncio.get_running_loop()
        for signum in (signal.SIGINT, signal.SIGTERM):
            loop.add_signal_handler(signum, task.cancel)
        with contextlib.suppress(asyncio.CancelledError):
            await task


asyncio.run(main())
```

Suppressing `CancelledError` lets the entrypoint finish normally after a stop signal.